**Isn't Mailtrap.io purely a testing service, where nothing ever gets delivered for real?**

No, testing is only half of it. The Mailtrap listing in the Claude marketplace describes Mailtrap.io as "a comprehensive email platform that helps developers and teams test, debug, and deliver emails safely." According to that description, the platform provides two kinds of service: email testing, which it calls the sandbox, and email delivery. The Mailtrap plugin reflects both sides, since it lets an AI assistant test emails in the sandbox environment and also send them through Mailtrap's delivery API.